`/model` in Claude Code confirms which model the session is using, and it is one of the first checks when response quality seems low with no error shown. Two things can leave you on a smaller model than you meant to use: an earlier choice made with `/model` itself, or an `ANTHROPIC_MODEL` environment variable.